If a workspace on Claude Platform on AWS stops using its bucket, it leaves Enterprise Frontier Safeguards, the beta feature that relies on that bucket. Changing to a different bucket is also possible, so the step known as customer-owned storage counts as partly undoable. Two points belong in the plan: each bucket should serve a single Anthropic organization, and Access Transparency, which records Anthropic personnel access to the data it covers, can be turned on permanently by this step.